A cache hit in Claude API prompt caching happens when a recent query has already cached the prompt prefix up to the specified cache breakpoint, which is the point marking where the cached portion ends. The system then uses the cached version, reducing processing time and cost. A miss is the other outcome of that check: the system processes the full prompt and caches the prefix once the response starts.